**`Access-Control-Allow-Headers` for Claude for M365 gateways**

`Access-Control-Allow-Headers` is the header an LLM gateway returns to the browser's CORS preflight, the OPTIONS request made ahead of a cross-origin call. For the Claude for M365 Office add-ins, it lists the request headers that the add-in sends, for example:

```
Access-Control-Allow-Headers: x-api-key, authorization, content-type, anthropic-version
```

Under the Fetch specification, the `*` wildcard does not cover the `Authorization` header. A deployment that sets `gateway_auth_header: authorization` in the add-in manifest must therefore name `authorization` explicitly in this list.